`tui` is the Claude Code setting that selects the terminal UI renderer. The value `"fullscreen"` gives the flicker-free alt-screen renderer with virtualized scrollback, while `"default"` gives the classic main-screen renderer. Any settings file can hold the key (user, project, local or managed), and running `/tui fullscreen` or `/tui default` writes it for you. It is unset by default, in which case Claude Code picks the renderer.

```json
{
  "tui": "fullscreen"
}
```